A game developer has been running one very long Claude Code session to rework a save system. He wants to know what will happen when the session runs out of room, and whether the work simply stops.

The work continues through compaction. The context window, meaning everything the model can see at once, is a hard cutoff. When a Claude Code session nears the end of that window, the task is automatically summarized into a smaller description, and the model continues the work in a new context window. Anthropic's April 15, 2026 session management guide calls this process compaction.

He does not have to wait for the automatic version, because users can trigger compaction themselves. The command is:

```
/compact
```

Running it has the model summarize the conversation so far and replace the history with that summary.